**Q: I'm new to the claude-for-legal repo. One of our people is about to go out on leave. Is there something in the employment plugin that helps me keep an eye on the dates?**

Yes. The Employment Counsel plugin (`employment-legal`) in Anthropic's claude-for-legal GitHub repository includes a skill named log-leave. It adds a new leave to the leave register, the file that holds the leave entries being tracked, and it collects only the minimum information needed to start tracking deadlines. The skill is meant for the moment an employee goes on leave and you want the leave tracker watching from day one. Three clocks are covered: designation, certification and exhaustion. As with everything the plugin produces, the output is a draft for attorney review, not a legal conclusion.